**Not every federation rule can live in Terraform**

When planning which federation rules to put under the Anthropic Terraform provider, set aside any rule that hands out `org:admin`. Managing such a rule is among the organization changes that the provider can't make on the Claude API, even while it runs with an `org:admin` credential. Rules of other kinds are declared as `anthropic_federation_rule` and need an `org:admin` token. The admin-granting rule is handled in the Claude Console.